# Plaintext transcripts in Claude Code

A transcript is the saved record of a Claude Code session. Claude Code does not encrypt transcripts or prompt history at rest, so the operating system's file permissions are the only thing that protects them. When a tool reads a `.env` file, or a command prints a credential, that value ends up in the session's transcript at `~/.claude/projects/<project>/<session>.jsonl`.

Three kinds of control reduce this exposure.

**Keeping secrets out.** Permission rules, which control the commands and tools that Claude can use, can deny reads of credential files.

**Keeping transcripts for less time.** The `cleanupPeriodDays` setting determines how long Claude Code keeps transcripts, and a lower value shortens that period. Transcripts from Claude Desktop's Code tab are kept at any age by default. The `desktopSessionCleanupPeriodDays` setting gives them an age limit too, but it has a version requirement that should be checked first.

**Not writing transcripts.** The available switch depends on the kind of session:

| Session | Switch |
| - | - |
| Interactive, `-p`, or Agent SDK | Set the `CLAUDE_CODE_SKIP_PROMPT_HISTORY` environment variable |
| `-p` | Pass the `--no-session-persistence` flag |
| TypeScript Agent SDK | Set the `persistSession` option to `false` |

The environment variable has the widest reach, and it also stops Claude Code from writing prompt history. None of the three switches makes a session leave the disk untouched. Some session files are still saved, such as debug logs while debug logging is on.